Eight commands, each paired with a skill of the same name, cover setup, triage, agreement review, access requests, impact assessments, regulatory gaps, policy drift and matter workspaces:

```
/privacy-legal:cold-start-interview
/privacy-legal:use-case-triage [activity]
/privacy-legal:dpa-review [file]
/privacy-legal:dsar-response
/privacy-legal:pia-generation [feature]
/privacy-legal:reg-gap-analysis [regulation]
/privacy-legal:policy-monitor
/privacy-legal:matter-workspace
```

Every one begins with the `/privacy-legal:` prefix. Together they form the full command and skill set of `privacy-legal`, the Privacy Counsel Plugin published in Anthropic's Claude for Legal repository on GitHub.